Tomás is writing setup instructions for a coding workshop. Some attendees use uv and others use pip, and everyone will run the same sample tool server. He wants the install step to give each person a library release on which the sample's first line works.

The sample is an MCP server, a program that offers tools to Claude, written for version 1 of the MCP Python SDK. It begins with `from mcp.server.fastmcp import FastMCP`, an import that fails on version 2 because that version renamed FastMCP. The fix is a version pin that keeps the SDK below 2. For attendees on uv, the command is:

```bash
uv add "mcp[cli]<2"
```

For those on pip, the same pin is:

```bash
pip install "mcp[cli]<2"
```

Tomás lists both commands, and each attendee runs the one that matches their installer.